**`events/*` requests on legacy MCP Inspector connections**

`events/*` requests belong to the MCP Events extension (`io.modelcontextprotocol/events`), and the MCP Inspector never sends them on a legacy-era connection, meaning one that follows MCP from before the 2026-07-28 revision. The **Events** tab is hidden on such a connection too. This holds even for a server that declares the extension in `initialize`, because Events exists only on the modern era.